**`toNodeHandler` and `createMcpHandler` behind bearer authentication**

`createMcpHandler` (from `@modelcontextprotocol/server`) and `toNodeHandler` (from `@modelcontextprotocol/node`) together build the request handler for a Model Context Protocol (MCP) endpoint in the TypeScript SDK. `createMcpHandler` takes `createServer`, a function that returns a new `McpServer` with its tools registered through `registerTool`. Placing `requireAuth`, the result of `requireBearerAuth`, ahead of the handler on the `/mcp` route puts the endpoint behind bearer authentication, as in the protocol version 2026-07-28 example:

```typescript
const handler = toNodeHandler(createMcpHandler(createServer));
app.all("/mcp", requireAuth, (req, res) => void handler(req, res, req.body));
```